Reviewing work from a Claude Code cloud session, Arjun has been typing feedback like "in the third function of the parser file, near the loop" into the chat. He also wants to see how the work differs from his team's `release` branch.

The session's diff view handles both. He opens it by clicking the line counts on the **Changes** card, which shows them after Claude pushes to a branch. There he can leave inline comments on specific lines, and then send those comments to Claude along with his next message.

By default the diff view compares the session's changes against the session's base branch. To measure them against `release`, or any other branch in the repository, Arjun selects **Compare against** and picks the branch he wants.